**My team keeps asking to stop approving the same connector actions in each new Cowork task. Can I let them?**

Yes, through an organization setting called **Allow "Always allow" for connector tools**. On Team and Enterprise plans you'll find it in Organization settings > Cowork, under **Permissions**. It controls whether members can skip the per-task approval for write-capable connector tools in Claude Cowork, meaning tools that can write rather than only read. The setting is off by default, which is why your team is prompted in every task. On Enterprise plans it works alongside custom role grants, and whichever layer is most restrictive wins.